The webinar "Scaling development with remote agents: Best practices and deep dive with Augment Code", from Augment Code and Anthropic, teaches developers to change roles. It covers the move from individual contributor to supervisor of AI engineering teams, a role that involves managing dozens of agents running in the cloud. One of its listed topics, "Mastering the supervisor experience", offers best practices for managing 10+ AI agents simultaneously.